**Q: Is it true that Anthropic's Verifiable React sample won't let a component get by with only happy-path checks?**

Yes. In Verifiable React, the todo app in anthropics/cwc-workshops, each component or feature is registered as a unit with fixtures, meaning named and reproducible render configurations. A fixture marked `probe: true` is an adversarial edge case. The README's position is that a unit with zero probe fixtures has only replayed the happy path.

The rule is enforced in `matrix.test.ts`, the CI path that runs every unit × fixture combination and asserts verdicts. That file requires every unit to have at least one probe fixture, so a unit that tests only the happy path cannot ship.